# Questions and Answers: Alerts and Safeguards While Claude Code Works

These answers reflect the hooks-patterns reference of the claude-automation-recommender skill in the claude-code-setup plugin. Hooks are commands that Claude Code runs automatically on events.

**How can a multitasking user avoid missing a permission request?**
The skill recommends a Notification hook with the `permission_prompt` matcher that plays a sound, sends a desktop notification or logs permission requests. Its example plays a sound:

```json
{
  "hooks": {
    "Notification": [
      {
        "matcher": "permission_prompt",
        "hooks": [
          {
            "type": "command",
            "command": "afplay /System/Library/Sounds/Ping.aiff"
          }
        ]
      }
    ]
  }
}
```

**What does each level of that JSON mean?**
The outer `"hooks"` object is keyed by event name, and `"Notification"` is the event here. It holds an array of entries. Each entry pairs a `"matcher"` with an inner `"hooks"` array of objects carrying `"type": "command"` and the `"command"` to run.

**How does a user learn that Claude is ready for input?**
An `idle_prompt` hook that plays a sound or sends a notification covers this. The reference's example runs the following command for that matcher:

```
osascript -e 'display notification "Claude is waiting" with title "Claude Code"'
```

**Which hook keeps edits away from secrets and git internals?**
That job belongs to a PreToolUse hook that blocks Edit/Write to `.env`, `.env.local`, `.env.production`, `credentials.json`, `secrets.yaml` and the `.git/` directory. The skill recommends it to prevent secrets from being exposed or git from being corrupted by accident.